`mcp_servers`, `tools` and `server_name` are the fields involved in fixing an MCP connector server name that Claude Opus 5.6 rejects. New conversations need the rename only in the first two. A running conversation needs it in the third as well: every `mcp_tool_use` block that you send back must carry the new name in its `server_name`. That change edits earlier turns, so you might have to drop the failing blocks.